The method of the Claude Cookbook's notebook on Claude API latency optimization has two defining traits. Techniques go in singly: the notebook applies one technique at a time to its sample agent and does not introduce them all together. Quality is also watched, through a check that output quality remains above a threshold. The notebook is runnable and builds a latency eval, an evaluation of response time, for that agent.